**Writing a parser for Message Batch results**

*I'm parsing Claude batch output myself. What does one record look like, and does the API version I use at download time decide its shape?*

The Message Batches API returns results as `.jsonl`: each line is a valid JSON object describing one request. A line carries the request's `custom_id` and a `result` object with a `type`. For `succeeded`, `result` also includes the full `message`. Here is a line with shortened text:

```jsonl
{"custom_id":"my-first-request","result":{"type":"succeeded","message":{"id":"msg_01FqfsLoHwgeFbguDgpz48m7","type":"message","role":"assistant","model":"claude-opus-5-6","content":[{"type":"text","text":"Hello! How can I assist you today?"}],"stop_reason":"end_turn","stop_sequence":null,"usage":{"input_tokens":10,"output_tokens":34}}}}
```

As for versions, the request that created the batch is the one that counts: batch results use that request's API version.